**Who reviews an entry before it is posted**

Qualified financial professionals should review every journal entry before it is posted: that is the condition attached to entries prepared with Anthropic's finance plugin. The same notice limits the tool's role to assisting with journal entry workflows and says that it gives no financial advice. Both statements come from the plugin's `journal-entry` skill in the anthropics/knowledge-work-plugins GitHub repository.